**Q: Canopy's sidebar only lists one "Board" entry, so I take it each project is limited to a single Kanban board?**

It is not. The build plan for Canopy, the JIRA-like app specified in Anthropic's archived `riv2025-long-horizon-coding-agent-demo` repository, allows multiple boards per project, and "Board" is the default name.

Each board holds an array of columns. A column has an `id`, a `name` such as "In Progress", a `statusCategory` (`todo`, `in_progress` or `done`), a `sortOrder`, an optional `wipLimit` (work-in-progress limit) and an optional header `color`. On the board itself, `filterQuery` is an optional JQL-like filter, and `swimlaneBy` takes one of `none`, `assignee`, `epic` or `priority`.